**Q: Quick one before I open a ticket: how many beta headers does a request with a task budget need, and is there a non-beta route?**

One, and there is no non-beta route. Task budgets are still in beta and limited to select models, so the request carries `task-budgets-2026-03-13`, the only beta header the feature requires. A task budget is an advisory token allowance that covers a whole agentic loop. The Python SDK takes the header in `betas`:

```python
client = anthropic.Anthropic()

with client.beta.messages.stream(
    model="claude-sonnet-5-6",
    max_tokens=128000,
    output_config={"task_budget": {"type": "tokens", "total": 40000}},
    messages=[{"role": "user", "content": "Audit the test suite and list the gaps."}],
    betas=["task-budgets-2026-03-13"],
) as stream:
    response = stream.get_final_message()
```

The header doesn't widen model support. Confirm that your model, Claude Sonnet 5.6 in this example, is listed for task budgets on your platform.